`"configs": {"zoom": {"enabled": false}}` disables zoom in `computer_toolset_20260801`, the toolset through which Claude Haiku 5.5 supports computer use. Zoom is enabled by default in this toolset. The setting is meant for environments that have no zoom implementation, a point to check when moving a computer use integration from Claude Haiku 4.5 to Claude Haiku 5.5.